Can the server's inference credential call `claude-haiku-5-5` (Claude Haiku 5.5) at your inference provider? Do you hold the `admin` role? Does the installed release include the feature, or does the server need an upgrade first? Those three questions cover what must be in place before you turn on risk detection, which checks agent sessions for risks in self-hosted Claude Managed Agents.